A customer-managed encryption key (CMEK) on Claude Enterprise affects every user in the organization: adding it turns off some features and changes others. Because the addition can't be undone, the way to try CMEK first is a separate organization. When the AWS KMS key has been added, tell your users which features changed.